**What shape is `trigger_context` in a Claude API deployment run?**

It is an object. The example deployment run for the beta Run Deployment Now endpoint (`POST /v1/deployments/{deployment_id}/run`) shows it with two members, a `type` whose value is `"schedule"` and a timestamp named `scheduled_at`:

```json
"trigger_context": {
  "scheduled_at": "2019-12-27T18:11:19.117Z",
  "type": "schedule"
}
```

The field belongs to the top level of the `BetaManagedAgentsDeploymentRun` object, the persistent, append-only record of one deployment execution. Its `type` is separate from the run's own top-level `type`, which is `"deployment_run"` in the same example.